Seeing who belongs to a workspace, with the Anthropic Rust SDK, means a `GET /v1/organizations/workspaces/{workspace_id}/members` request that comes back as `Page<BetaWorkspaceMember>`; the method is `list`, and its argument is `MemberListParams`. Bringing a new member in uses `POST` on that identical path, returns a single `BetaWorkspaceMember`, and is named `add`, with `MemberAddParams` as its argument. The beta resource holding both is `client.beta().organization().workspaces().members()`.

```rust
// list_params: MemberListParams -> Page<BetaWorkspaceMember>
client.beta().organization().workspaces().members().list(list_params).await
```